`listen.port` sets the port that the Claude apps gateway listens on, and its default is `8080`. On Cloud Run that default can stay unchanged, since it matches Cloud Run's default `PORT`. The alternative is to read the port from the environment:

```yaml
port: ${PORT}
```

A Cloud Run service for the gateway also mounts the config as a secret volume and sets `min-instances: 1`, which avoids a cold OpenID Connect (OIDC) discovery on the first request.